**Q: I'm a cardiologist. What would a colleague at UTMB actually see after logging into Qualified Health?**

Cardiologists at the Sealy Heart and Vascular Institute, part of the University of Texas Medical Branch (UTMB), log into Qualified Health's Claude-powered platform and see a census of patients. That census is a list of people whom AI has pre-screened and who have opportunities for more optimized management in areas like heart failure and valvular disease. Anthropic's case study says the system then brings forward relevant medical and historical context, balanced with evidence-based appropriateness criteria, to highlight patients who might otherwise go unnoticed but would benefit from improved management. The platform extracts and synthesizes the relevant details from each patient's chart.